A coding agent's model can be tricked or use bad judgment, and checks that sit outside it can catch those cases before an action runs. Leaders should therefore look for prompt injection probes, a separate evaluator model and static analysis of commands, and should treat "The model is very capable" as a weak reply. Anthropic lays out this criterion in its November 23, 2026 article "The enterprise guide to securing coding agents," under the question of whether actions are automatically inspected outside the model.